Before a contractor hands over a Zoom sign-in feature for an architecture firm's client portal, the firm's IT lead wants a short list of errors to look for.

The Zoom plugin's PKCE guide, in Anthropic's knowledge-work-plugins repository, lists three common mistakes with PKCE (Proof Key for Code Exchange). In this scheme the `code_verifier` is the app's random secret and the `code_challenge` is its hash.

1. **Not storing the `code_verifier`.** A verifier regenerated in the callback will not match the original challenge. The callback should read the stored one, as in `req.session.pkce_verifier`.
2. **Using the `plain` method.** It is less secure than `S256`, which applies SHA256 hashing.
3. **Exposing the `code_verifier`.** It must not appear in the authorization URL, which should carry only `code_challenge` and `code_challenge_method` from the PKCE values.